Removing duplicates from a wedding photographer's library takes dozens of tool calls, and Claude Sonnet 5.5 can go a long stretch without a word to her. The harness, meaning the code that runs the tool loop, can prompt an update.

Have it count consecutive tool-calling steps that send the user neither text nor a progress update. After several in a row, five for example, it appends a one-turn reminder after the latest tool results, sent as a turn-scoped system message (in beta):

```text
The user hasn't heard from you in a while: say in a few words what you're doing, then continue.
```

If the turn stays quiet, stop after two or three reminders, because Claude Sonnet 5.5 can treat frequent harness text after tool results as possible prompt injection. Leave every reminder in the history on later requests, which keeps the prompt cache and preserved thinking intact.